**Timeline of a Zoom OAuth app, from creation to going live**

The Zoom App Marketplace (marketplace.zoom.us) is where developers create, configure and publish Zoom apps, according to a reference file in the general skill of the Zoom plugin. The plugin is a partner-built Claude plugin in Anthropic's knowledge-work-plugins GitHub repository, and the file explains how to move around the Marketplace's developer portal. Here is how one OAuth app passes through the portal that it describes.

**Creation.** The app originates in Build App, the section of the portal's Develop area meant for new apps.

**Credentials.** As an OAuth app, it has a Client ID and a Client Secret. The reference calls the Client ID a public identifier. The Client Secret has stricter rules: it stays secret and is used only on the server side.

**Ongoing work.** Two other Develop sections serve an app that already exists. Manage is for editing it, and Logs lets the developer view API and webhook logs.

**Publication.** The reference lays out five steps for getting the app onto the Marketplace, in this order:

1. Complete the app configuration.
2. Submit the app for review.
3. Address feedback.
4. Get approved.
5. Go live.

In this sequence, configuration is finished before submission, feedback is dealt with between submission and approval, and going live comes last, after approval.